**Why start with the weaker clues?**

Replays cost money, and a named edit shape is not yet a line of code. Those two facts explain why someone hunting the history edit that invalidates `thinking` blocks on a Claude model with preserved thinking begins by diffing consecutive request bodies and reading the code. Both narrow the search early and localize the break afterwards. As proof, though, the code read is weakest, the diff is stronger, and the strongest is the Claude API's own diagnosis.